**Q: Why are `web_fetch` and `web_search` switched off in the agent for the claude-quickstarts OpenShell demo?**

Those tools run on Anthropic's side, so they never pass through the NVIDIA OpenShell sandbox, and the rules in `policy.yaml` do not apply to them. The demo's agent file, `agents/openshell-demo.md`, turns both off so that the sandbox is the agent's only route to the network.

Keep the same boundary in mind when extending this Claude Managed Agents demo. MCP servers also run on Anthropic's side, so any MCP server you add to the agent is another route to the network, outside the sandbox policy.